**Troubleshooting: a markdown file of Claude eval inputs renders wrongly after one case**

*Symptom.* You wrote the inputs for a Claude app's eval (test cases that the app is run on and graded against) into a markdown file for the owner to review. Partway down, one case's text spills out of its code block and the following sections look scrambled.

*Cause.* That case contains its own line of backticks, which closed the fenced block early.

*Fix.* Make each fence longer than the longest run of backticks in the text it wraps. The default review layout opens with a table of `id`, `tags`, `expected` and the path of any attached file, then gives every case a section. Here the case holds a three-backtick run, so its fence uses four:

`````markdown
| id | tags | expected | attached file |
|----|------|----------|---------------|
| c07 | billing | escalate | |

## c07

````
My export fails with this:
```
error: timeout
```
````
`````

*A fix to avoid.* Switching to an HTML page that you write yourself trades a rendering bug for a security hole. Inputs taken from production transcripts, support tickets and logs are untrusted text. Interpolated into your own HTML, a `<script>` tag from a ticket can run in the reviewer's browser.

*Another route.* In the Claude API skill's build-eval workflow (`/claude-api build-eval`), cases that already have the row shape used for eval results can go through the report builder instead. Run it on them and give the reviewer the `report.html` that it produces. For cases in any other shape, markdown remains the default.